Omar tests his internal Q&A bot by checking whether each reply matches a stored answer word for word. Nearly everything fails, including replies that are right but use bullet points or add a helpful example.

Grading on substance with a model as judge solves this, as in the end-to-end evaluation of the Claude Cookbook's retrieval augmented generation guide (July 2, 2024). There the judge, Claude 3.5 Sonnet, compared each Generated Answer with a reference called the Correct Answer. It marked an answer correct when the wording or format differed, or when extra detail appeared, provided that the critical information was kept and nothing contradicted the Correct Answer.

For instance, it accepted an answer on embedding formats that was rearranged into bullets, and one on prompt chaining that added points about traceability and debugging. Omar can replace string matching with the same comparison.